**Code Mode script rules changed in Claude Code 2.1.329**

Code Mode in Claude Code gained one refusal and lost another in version 2.1.329 (November 19, 2026). It began refusing a script's read of a line range over 256 MiB, since such a read could use gigabytes of memory. It also began running scripts that declare their own `log`, `preview` or `sleep`, which earlier versions had refused.